Inputs and outputs that are never used to train models or classifiers, are never reviewed by a person at Anthropic or the cloud provider, and are retained by neither of those two parties: these are the three commitments Anthropic makes to companies building on Claude. The stored data serves only automated safety monitoring, and besides that monitoring only the owner of the storage can access it. Anthropic attaches these guarantees to Enterprise Frontier Safeguards (EFS).